`BoardSchema` and `BoardColumnSchema` describe Kanban boards in the Canopy build plan from Anthropic's archived `riv2025-long-horizon-coding-agent-demo` repository. A column has an `id`, `name`, `statusCategory`, `sortOrder`, an optional non-negative integer `wipLimit` and an optional `color`. A board has a `name` defaulting to 'Board', `columns`, an optional `filterQuery` and `swimlaneBy` defaulting to 'none'. Boards have no Create schema, and `UpdateBoardSchema` is a separate Zod object of optional fields.

```typescript
export const BoardColumnSchema = z.object({
  id: z.string().uuid(),
  name: z.string().min(1),
  statusCategory: StatusCategory,
  sortOrder: z.number(),
  wipLimit: z.number().int().min(0).optional(),
  color: z.string().optional(),
});

export const BoardSchema = z.object({
  id: z.string().uuid(),
  projectId: z.string().uuid(),
  name: z.string().default('Board'),
  columns: z.array(BoardColumnSchema),
  filterQuery: z.string().optional(),
  swimlaneBy: z.enum(['none', 'assignee', 'epic', 'priority']).default('none'),
}).merge(TimestampFields);
```